**Q: Once Claude has seen my tool definitions on the first request, can I leave them off the later ones in the loop?**

The pattern in Anthropic's tool-using agent tutorial sends them every time. Its hand-written Python loop calls `client.messages.create` in two places: once ahead of the `while` statement to get the first `response`, and again at the bottom of each iteration to overwrite it. Both calls carry the model, the token limit, the `tools` array of definitions and the `messages` history.

```python
response = client.messages.create(
    model="claude-opus-5-6", max_tokens=1024, tools=tools, messages=messages
)

while response.stop_reason == "tool_use":
    # run the tools, append Claude's reply and the results to messages
    response = client.messages.create(
        model="claude-opus-5-6", max_tokens=1024, tools=tools, messages=messages
    )
```

Reassigning `response` gives the `while` condition a fresh `stop_reason` to test on each pass.